An engineering director is writing a short proposal to change how his team's agent talks to Claude. His reviewers want a number: how much sooner do replies start when an agent stops re-uploading its history?

Anthropic published one figure when it announced message threads on November 2, 2026. Message threads is the Messages API feature, released in public beta, in which an agent sends only what is new on each turn. Anthropic reported that, with the feature on by default for most Claude Code users, requests with 500k to 1M tokens saw median time to first token (TTFT) drop by about 35%. TTFT is the wait before Claude begins responding. The director should quote the figure with its conditions. It is Anthropic's own result, it is a median, it comes from Claude Code, and it applies to requests of 500k to 1M tokens.